**Enabling Research in a Claude chat**

Research, Claude's feature for multi-search investigations with citations, is turned on in two clicks. First click the "+" button on the bottom left of the chat interface, then click "Research." A blue indicator appears at the bottom of the chat window afterward. The feature is available on paid plans (Pro, Max, Team, Enterprise) in Claude on the web, Claude Desktop, and Claude Mobile, and it needs web search turned on to function.